**Markdown link limit in `REVIEW.md`**

Code Review in Claude Code allows 64 or fewer Markdown links across the root `REVIEW.md` and the files it includes with `@` lines. Links to `http`, `https`, or `mailto` addresses don't count, links to `#` anchors don't count, and links inside an included skill file don't count. Going past 64 makes the review skip the whole root `REVIEW.md`, not only the included files, and the check run says the instructions weren't applied.